So far every client of a mining-equipment safety-manual assistant has hosted storage on AWS. The next one uses Google Cloud, and the developer has started searching for a separate endpoint to register its bucket.

No separate endpoint is needed. For Enterprise Frontier Safeguards (EFS) on Claude Platform, a customer's Google Cloud Storage bucket is registered with the same Admin API request as an Amazon S3 bucket: `POST /v1/organizations/external_storage`, or `client.beta.organization.external_storage.create` in the Python SDK. The part that changes is `provider_config`. Remove the one whose `type` is `aws` and put in the `gcp` one, the same one used to register an organization's own Cloud Storage bucket.

Keep `user_profile_id` in the request, set to this client's user profile ID. It can't be added after registration, and without it other customers' data can end up in the bucket.